**Anthropic.Bedrock 1.1.0: Managed Agents on Amazon Bedrock**

Anthropic.Bedrock 1.1.0, released on 2026-12-01 as part of the Anthropic C# SDK, added support for Claude Managed Agents on Amazon Bedrock. This was the release's single listed feature. It was separate from version 0.3.0 (2026-04-08), whose note reported support for Claude Managed Agents without naming Amazon Bedrock as the platform.